**Q: I'd like a tag called "Cost Code" in Claude Enterprise. If we change our naming convention next year, I can just rename it, yes?**

No, a project tag's name can't be changed after it's created, so settle your convention first. An Owner creates the tag, which is the spend category you report on, by clicking "Create tag" and entering a name. The name must be lowercase with no spaces, so you'd enter `cost_code` rather than "Cost Code."

Users still see a readable label, because Claude displays `cost_code` as "Cost code." CSV files and the APIs use the name exactly as you entered it, so scripts and spreadsheets should look for `cost_code`.